Whether a library can ship, what copyleft obligations sit in a manifest, SBOM or repo, whether licenses are compatible, and whether code is ready to be open-sourced are all open source compliance questions. Anthropic's anthropics/claude-for-legal repository on GitHub addresses them with a license check that accepts a whole dependency list, one library, or code headed outbound. That check is the `oss-review` skill, which belongs to the IP Counsel plugin, `ip-legal`.